Tomás maintains an editor plugin that fetches a server's resource list in three batches over a slow connection. His code starts one timer when the first batch arrives and throws away all three when it runs out, so the last batch is discarded earlier than necessary.

Under the Model Context Protocol (MCP) specification, version 2026-07-28, every page of a paginated list response carries its own `ttlMs`, the number of milliseconds for which the client may consider that result fresh. The freshness clock for a page starts when that page was received, not when the first page arrived. Tomás records a separate receipt time, `t_received`, for each `resources/list` page and tests each one on its own:

```
now < t_received + ttlMs
```

While this holds, the page is fresh. The value is a hint only, because the server may change the data sooner.